**Locking the effort level for a whole organization**

An admin who wants the effort level in Claude Code locked across an organization does it through managed settings. The ability arrived on December 8, 2026, with version 2.1.340 of Claude Code, and it was aimed at admins acting for their organization. The managed setting that locks the effort level is named `lockedEffortLevel`.